**Q: One team here runs self-hosted Claude Managed Agents on Kubernetes and another on Docker Compose. Both rolled back. Is it the same knob to bring idle cleanup back?**

The setting that controls when idle sessions lose their `/workspace` files differs by platform:

| Platform | Setting | File |
| --- | --- | --- |
| Kubernetes | `dispatcher.retentionDays` | Sandbox values files |
| Docker Compose | `CMA_SANDBOX_WORKSPACE_KEEP` | `.env` |

Both teams edit the files of the release that is running now and enter the value recorded before the rollback. On Compose, delete the line instead if it was added only for the rollback. Neither team should proceed while on 0.17.x or earlier, or before the usual idle limit has passed since a restore. Copy wanted session files first, since sessions past the limit can lose them within minutes.